Restricting one customer while leaving the rest of an organization out of it requires knowing which requests belong to that customer. On the Claude API, all requests arrive under the organization that calls the API, so Anthropic needs a way to sort one customer's traffic from other customers' traffic and from the company's own calls. When it has one, a ban or restriction can target that customer's record alone. User profiles, created one per end customer, supply that separation.